**Stopping one action for everyone, panel included**

At a logistics firm, several warehouse analysts added a local MCP server named `inventory` to Claude Desktop on 3P as an extension. It shows an interactive stock table with a delete button. Dana, the IT administrator, wants the `delete_item` tool never to run, and so far she has asked each analyst to switch it off.

That workaround leaves a gap. The table is an MCP App, a widget returned by the server. In Claude Desktop 19.28495.1 or later, in a Code session on the device or in WSL, such a widget can call a tool that the user turned off or set to **Blocked**.

Dana should block the tool in the organization's settings. Claude Desktop refuses a widget's call to any tool blocked there. One way is to list the tool in `disabledBuiltinTools` in the form `mcp__<server>__<tool>`, here `mcp__inventory__delete_item`.